**Two different 400s on my failure path**

*Testing timeouts in a camera-capture tool with the Claude Messages API. An empty failed result got rejected, so I attached the last frame, and that got rejected as well. What does it want?*

It wants text that says what failed. Two rules cover any `tool_result` marked `status: "failed"` or `is_error: true`:

- Missing or empty `content` returns ``content cannot be empty if `is_error` is true``.
- A block of another type, such as your image, returns ``all content must be type `text` if `is_error` is true``.

Both messages mention `is_error` even when you used the async tools `status` field. Send something like this:

```json
{"type": "tool_result", "tool_use_id": "toolu_01", "status": "failed", "content": "Camera timed out during capture."}
```